**Q: Does an MCP server have to be deployed in the cloud somewhere? Mine would just be a program on my laptop, so I'm not sure it counts.**

It counts. In the Model Context Protocol (MCP), an MCP server is a program that provides context to MCP clients, the components that connect to it on behalf of an AI application. The term refers to the program that serves context data, regardless of where it runs.

MCP servers can execute locally or remotely. The filesystem server that Claude Desktop launches runs on the same machine as Claude Desktop, while the official Sentry MCP server runs on the Sentry platform. Both are MCP servers.